A cooking instructor shows a recipe panel over her video while she teaches. When she demonstrates a knife technique, the panel blocks her hands, so she asks her developer for a way to hide it for a minute without shutting the app down.

In Zoom Apps SDK camera mode, which overlays content on the user's camera feed, such a panel can be a webview drawn with `zoomSdk.drawWebView`, rendering the app's home URL off-screen. According to the Zoom plugin in Anthropic's knowledge-work-plugins repository, `zoomSdk.clearWebView()` hides that overlay while the app keeps running:

```javascript
// Hide webview (app keeps running)
await zoomSdk.clearWebView();
```

That differs from `zoomSdk.closeRenderingContext()`, which exits camera mode. The plugin's quick start includes `clearWebView` next to `drawWebView` in the capabilities given to `zoomSdk.config()`.